The `trade-study-report` skill in Claude for Manufacturing sets a precondition on its weighted-total calculation: the direction of every criterion must be explicit and verified first. Direction means whether a lower or a higher value is better. Mass and cost are lower-is-better, while other criteria are higher-is-better. The skill warns that a criterion set backward silently inverts the result, and that nothing about the arithmetic will look wrong when this happens.